**Two teams on Google Cloud, two different Claude retirement dates**

*My teammate and I both use Claude on Google Cloud, and we're quoting different end dates for the same model. One of us must be misreading, surely?*

You could both be right. Google Cloud offers Claude in two forms, and their retirement rules differ.

Claude Models on Google Cloud (Anthropic managed) is operated by Anthropic, so the dates on Anthropic's model deprecations page apply to it. If it has its own date for a model, that page gives the date with the platform's name.

Claude Models on Google Cloud (Google managed) is partner-operated and sets its own retirement schedule. A model's lifecycle status, as well as its dates, can differ there, so consult that platform's model table.

Confirm which form each of you is calling before comparing dates.